**Q: With extended thinking on, can I still tune `top_p` in the Claude Messages API? I wanted something like 0.9.**

Tuning became possible, but 0.9 falls outside the range that was announced. From May 22, 2025, Messages API requests with extended thinking enabled could set `top_p`, the nucleus sampling parameter, to values between 0.95 and 1. A value such as 0.97 fit within that window:

```json
"top_p": 0.97
```

That same release also changed the default `top_p` for all models from 0.999 to 0.99, and both of those values lie inside the 0.95 to 1 range.